An administrator who needs to adjust session limits, decide which products members receive, or configure telemetry in Claude for Government makes those changes in one area of the admin portal. Tenant administrators and organization owners both work there, each for the people under their management, and they see an identical list of settings whether they are at the tenant or the organization level. That area is the Config page, found under **Settings > Config**.